**Q: My understanding is that an agent in the Archil EDGAR demo can read some of the credentials in its sandbox. Is that right, and which ones?**

That is right. The anthropics/claude-quickstarts demo uses three credentials. The environment key claims work and goes into each sandbox for `ant beta:worker run`. The Archil mount token goes into each sandbox for `archil mount`. The Archil API key stays on the host.

An agent runs bash in its sandbox, so it can read the two tokens placed there: the environment key and the mount token. For that reason the sandboxes protect the host, but they do not protect sessions from each other. The demo's README advises scoping the token to a disk that holds nothing else.